Suppose a person with a paid Claude plan receives a plan as a gift, cancels it, and then resubscribes before the gift runs out. The gift ends on its original end date all the same, and the earlier paid plan does not start again. Had the person simply cancelled, access would have continued to the end date, followed by a move to the Free plan. This is how cancellation works for a gifted Claude plan.